**Which port does a Claude Tag entry cover if you name none?**

It's 443 for an allow entry and all of them for a block entry, when the entry is newly added through the Claude Tag API (beta, Claude Enterprise organizations only). To pick others, give numbers between 1 and 65,535 in the `ports` list of the entry's `match` object. A block entry may instead send `null` to span every port. An allow entry has no such option and needs a list. In an environment that Anthropic hosts, an allow entry also can't give Claude access to HTTPS on a port other than 443.